An infrastructure engineer wanted a fully scripted rollout for a cafeteria-menu planner, with no clicks in any web interface. One step refuses to cooperate: connecting the workspace to the organization's Amazon S3 bucket returns `baa_confirmation_required`.

The code means that the organization has a Business Associate Agreement (BAA). It can come back from the Admin API in two places when customer-owned storage is used under Enterprise Frontier Safeguards (EFS, in beta): an attach request that updates an existing workspace, and a Create Workspace request that includes the bucket.

The fix happens in the Claude Console. Turn on EFS there and select the checkbox about protected health information. As for leftover state, a Create Workspace request that returns this code creates no workspace, and an attach request changes nothing unless its `message` lists changes that were saved.